The Synapse.org connector shows authorized users, through Claude, how a Synapse project is organized: the hierarchy of its folders, files, tables and datasets. This view helps with organizing and monitoring data assets. A typical prompt is "Explain the files and folders in the public AACR Project GENIE project". Another asks for a quick overview of the data assets in the SEA-AD challenge project with agentic track (syn66496696).